# Porting a Safety Case watcher from Amazon S3 to Google Cloud Storage

A team using Enterprise Frontier Safeguards (beta) has a scheduled job that watches its Case bucket, where Anthropic writes Safety Case files (requests to investigate messages) and Safety Notice files. A second deployment uses Google Cloud Storage, in a bucket built with the Terraform file from the Claude Console. Most of the job carries over.

**What stays.** The comparison logic is independent of the provider. In Python:

```python
def watched_prefixes(organization_id=None):
    root = f"{organization_id}/" if organization_id else ""
    return [root + "review-cases/", root + "review-notices/"]

def new_objects(current_keys, previous_keys):
    return sorted(set(current_keys) - set(previous_keys))
```

Each run lists both prefixes, compares the result with the previous run's list, and alerts on every new object.

**What changes.** The listing call is `ListObjectsV2` on S3 and the JSON API's `Objects: list` method on Cloud Storage. The paths change too: in this Cloud Storage setup, each one begins with a folder named after the Anthropic organization ID. Pass that ID to `watched_prefixes` so that the job lists `<organization ID>/review-cases/` and `<organization ID>/review-notices/`.

**What belongs to S3 only.** S3 has an event-driven alternative: CloudTrail data events on the two prefixes, with an Amazon EventBridge rule for `PutObject` and `CompleteMultipartUpload`. That rule can fire again for a file it has already matched, because Anthropic can overwrite a Safety Case file, as it does on closing. Handlers behind it must read `status` in the file.

Both S3 methods leave the bucket unchanged. Anthropic doesn't recommend using the S3 bucket's own notification settings, and after deployment the setup file asks for no configuration edits other than setting `ReviewExpiryDays`.